**Why a model keeps resending an invalid argument to an MCP tool**

A loop in which a model submits a past date to a flight-booking tool, gets rejected, and submits another past date until the task fails is the problem case described in Model Context Protocol (MCP) proposal SEP-1303. The cause it names is the server's choice of error type. The validation failure came back as a Protocol Error, a JSON-RPC error like `-32602` "Invalid params", which does not reach the model's context window, leaving only blind retries. SEP-1303 was created 2025-08-05 and reached Final status; it records the design as accepted and does not reflect later protocol changes.